**I was poking around claude-agent-sdk-python and assumed its changelog command could run any shell command it likes, even push the release. Is that how it's set up?**

No, the list of permitted tools is narrow. The `generate-changelog` command in Anthropic's claude-agent-sdk-python repository, stored at `.claude/commands/generate-changelog.md`, declares its tools in a single line of frontmatter, the metadata block at the top of the file:

```
allowed-tools: Edit, Bash(git add:*), Bash(git commit:*)
```

That line permits three things: editing files through `Edit`, and running the shell commands `git add` and `git commit` through `Bash`. Pushing does not appear in it. The permissions match the command's job, which is to update CHANGELOG.md for a new version and then commit the change.